Deciding what to put into a CLAUDE.md file, what to omit, how to show a suggested edit and how to check it afterward are four separate questions, and one Anthropic reference document answers all of them. It is update-guidelines.md, found at `plugins/claude-md-management/skills/claude-md-improver/references/update-guidelines.md` in the claude-plugins-official GitHub repository. The path shows where it belongs: it supports the claude-md-improver skill, which is part of the CLAUDE.md Management plugin for maintaining and improving CLAUDE.md files.